**If a Security posture attestation ends on March 10, it still counts through the end of that day, right? I'm reading results from the Compliance API.**

It doesn't. The attestation is out of effect from 00:00 UTC on its end date, so March 10 itself is not covered, and the cutoff follows UTC, not your local time.

You won't find the end date in the response from `GET /v1/compliance/organizations/{organization_id}/security_posture`. The attestation's `state` field decides whether it is in effect: `review_due` means the end date has come, unless `check_passing` or `setting_changed` also applies and is reported first. When an end date was saved, you can read it as `review_date` on the attestation activity.